**I have an `update_doc` tool that changes a resource. How do I time the gap between calling it and subscribers hearing about it in the MCP Inspector? Can I fire 20 calls in parallel?**

Combine `--load-subscribe` with the tool (or with a scenario), which gives you a triggered fan-out run. The Inspector assumes every successful call updates the resource exactly once, and it measures delivery latency starting from the moment that call began.

Parallel triggers aren't allowed. `--load-concurrency` has to be `1`, because calls go out one after another so that each notification can be paired with the call that caused it.

```bash
mcp-inspector --cli https://example.com/mcp --method tools/call \
  --tool-name update_doc --tool-arg id=1 --load --load-requests 100 \
  --load-subscribe docs://1 --load-subscribers 50
```

Here 100 calls to `update_doc` should each notify all 50 subscribers of `docs://1`.